Claude Code keeps saved sessions per project directory, so the directory you are in determines which ones you see first. Two groups are listed by default: the current worktree's sessions, with background sessions among them tagged `bg`, and sessions begun somewhere else that used `/add-dir` to add this directory. That list is the session picker, which `claude --resume` opens.